Every week a release manager has to remember to start the shift handover, and she would like to hand that chore off by describing it in a sentence. Anthropic's Continuous Integration team schedules such work in Slack through Claude Tag, which engineer Sachin Malhotra called the backbone of their on-call agent in his August 18, 2026 article. Routines, meaning the regular actions Claude takes, are scheduled in the on-call channel with natural language prompts like this one:

```
run CI handoff every Monday at 9:00am EST.
```

That channel is the center of the setup in other ways too. Claude Tag holds memory across it and provides the interface through which engineers give per-turn instructions during an incident. Claude also reacts in real time to events in the on-call channel and in others.